The `cold-start-interview` skill of Anthropic's `ai-governance-legal` plugin begins by reading the config file `~/.claude/plugins/config/claude-for-legal/ai-governance-legal/CLAUDE.md` and acts on its state:

- If the file does not exist, it starts the interview.
- If it contains `<!-- SETUP PAUSED AT: -->`, it greets the user and offers to resume from the paused section.
- If it has `[PLACEHOLDER]` markers but no pause comment, it offers to start fresh or resume where the placeholders begin.
- If it is fully populated, it skips setup unless `--redo` is given.